**Case Notes: What Three Founders Valued in Building on Claude**

These notes summarize three profiles from Anthropic's Problem Solvers page. The judgments belong to the founders, and none of them names a specific Claude version.

**Case 1: Cognition, benchmark results.** Scott Wu, co-founder and CEO, was competitive programming's world champion at 17. Anthropic describes his company as the team behind the first AI software engineer. Given early access to a new Claude model, Wu put it through Cognition's toughest benchmark. The model held up, and the partnership with Anthropic deepened after that. He said: "The models Anthropic built have been pretty clearly ahead of the curve. Engineers are going three, five times faster — and just shipping so much more."

**Case 2: Genspark, reasoning.** CTO Kay Zhu chose Claude for its reasoning capabilities. Every other model, he said, required Genspark to predefine every step, while Anthropic's model "changed everything about how we build."

**Case 3: Lovable, trust and people.** Lovable lets anyone build software through conversation, without an engineering team, and Anthropic reports that millions of people were on it two months after launch. Co-founder and CEO Anton Osika holds that the most underrated advantage in AI is trust, which takes craft, care and obsession to gain. He advised founders working with Anthropic to dig into a partnership, ask for help and spend time with the team, whom he called "humans who really care."

**For other founders.** The Claude Startups Program provides credits for building on Claude models, plus community and resources to support growth.